By the time a client of the Claude Managed Agents beta is told that a workflow run ended in error, that same error has already been sent in an earlier event on the session's stream. This ordering holds for sessions whose agent has dynamic workflows turned on. A handler reading such a run's events therefore meets `workflow_run.error` first, and the closing `workflow_run.status_ended` second.